**`configs` and `default_config` in a returned memory toolset**

The `configs` array of the memory toolset (`memory_toolset_20261030`) appears in the agent object returned by Create Agent for Claude Managed Agents on Amazon Bedrock (beta, `POST /anthropic/v1/agents`). It holds the per-tool entries that the request sent, in the request's order, and is empty if the request sent none. Each entry carries `type` and `name`, which hold the same memory tool identifier (such as `memory_read`), an `enabled` boolean, and a `permission_policy` that is an always-allow, always-ask or auto policy. Beside it, `default_config` gives the resolved default configuration for the toolset's tools.